**Our gateway team needs time to support the Auto mode review. Is there a config key I can flip in the meantime so turns stop failing?**

Yes. For Claude Desktop on third-party (3P), set `inferenceGatewayAutoModeServerChecks` to `false`. That turns off server-side Auto mode checks, and it's one way to stop Auto mode turns from failing until your LLM gateway meets the requirements for the provider's Auto mode review.

It has a time limit: this setting on its own works only until the built-in safety check ends. For a workaround that still holds after that point, turn off both **Allow Auto mode** (`autoModeEnabled`) and **Server-side Auto mode checks**, then have users quit and reopen Claude Desktop.